**I'd like Claude to look at my PocketSmith budget, but I don't want it editing anything. I assume full access is the only option?**

It isn't the only option. PocketSmith Complete Access, the connector in the Claude marketplace that gives Claude full access to your PocketSmith personal finance data, has a read-only counterpart. PocketSmith offers that version for people who don't want Claude ever to modify their data, which is your situation. The difference matters because the Complete Access connector includes tools that change records, such as `create_transaction` and `delete_transaction`. If Claude should only read your finances, choose the read-only version of the connector.